`"violations"` (plural) and `"violation"` (singular) are keys from two different Python content moderation examples for the Claude API. The plural key belongs to batch moderation, where several messages share a prompt, and it holds a list of the messages that contain violations. The singular key belongs to `moderate_message_with_definitions`, which assesses one message, and it is a Boolean denoting whether that message should be moderated.

```python
# Batch: a list of flagged messages
for violation in response_obj["violations"]:
    print(violation["id"])

# Single message: a Boolean
contains_violation = assessment["violation"]
```